# Planning meeting minutes: log-analysis agent on Claude Platform on AWS

**Project.** An agent in Claude Managed Agents (beta) analyzes a batch of application logs per run and looks up service owners through an internal API behind the company firewall. An MCP server fronts that API. The team accesses Managed Agents through Claude Platform on AWS and is considering a self-hosted sandbox, in which a worker on its own hosts runs the agent's tool calls.

**Item 1: Does the internal API force self-hosting?** Wen assumed it did. Farah corrected this: where the agent's code runs and how Anthropic reaches MCP servers in the network are controlled separately, by self-hosting and by MCP tunnels. A session in Anthropic's cloud sandboxes could reach the owner-lookup server through a tunnel. The team chose self-hosting for a different reason, which is that it wants the analysis to run on its own hosts.

**Item 2: How do the logs reach each session?** The draft attached them as `file` resources. A self-hosted environment rejects those with a 400 error, as `memory_store` is the only resource type it supports. The way to hand a self-hosted session its own input files is to stage files for the session.

**Item 3: How does the worker sign in?** Claude Platform on AWS gives the worker two options: AWS IAM (SigV4), or an API key generated in the AWS Console. The team picked IAM.

**Actions**

- Wen removes the `file` resources from the draft and adds a staging step.
- Farah prepares the IAM principal for the worker.